**Questions to settle before adding Resumable Messages to an existing Claude integration**

*Where can it run?* Resumable Messages, which lets a paused response be resumed with a token, is in beta everywhere it's offered, under the header `resumption-2026-10-08`. That covers the Claude API, Amazon Bedrock, Claude Platform on AWS, Claude Models on Google Cloud (Anthropic managed and Google managed), and Microsoft Foundry. It's not available in AWS GovCloud, and on `bedrock-runtime` it works through InvokeModel only, not Converse. Supported models include `claude-opus-5-6`, `claude-haiku-5-5`, and `claude-opus-4-8`.

*We already use batches and tools. Does that change anything?* Yes. Four features come with specific rules when combined with Resumable Messages: the Message Batches API, message threads, tools, and the SDK. As one SDK example, its streaming helpers move an unfinished block from `content` to `incomplete_content`, while a raw stream doesn't fill that list.

*Can we hold a token in a job queue and resume whenever a worker is free?* Check the limits first. Token lifetime and token size are both documented, and they determine whether a queue's delay and storage are suitable.

*May a worker adjust the request before resuming?* The documented limits also say which request fields can change. Confirm that a field is among them before editing it.

*What happens when the model refuses?* The response has `stop_reason` set to `refusal`, and its tool calls must not be run. Fallback is possible: a second model can pick up the refused turn. The signal is in `stop_details.resumption`, whose type at a refusal can be `available_on_other_model`. That value differs from `available`, so ordinary resume logic should match `available` exactly and route refusals to their own handler.